**One refresh at a time for each customer**

To keep a customer's refresh token from going out twice, Anthropic's Linked billing sample (Claude Platform OAuth, a Beta Service) locks that customer for the whole span between loading the old tokens and storing the new. The Python lock lives in the process:

```python
connection_locks: defaultdict[str, threading.Lock] = defaultdict(threading.Lock)
```

Other replicas never see it, so a lock that they all share is your job. Crashes are covered separately: the stored record is marked before sending, with `on_hold` in Python, `onHold` in TypeScript, Java and PHP, and `OnHold` in C# and Go.